**StubHub on the Claude marketplace: how many tools, and what are their names?**

Three tools appear on the StubHub listing on the Claude marketplace: `event_search`, `fetch_listings` and `highlight_listing`. They are shown under the "Tools" heading of the page at claude.com/marketplace/plugins/stubhub. When writing the names out, watch the endings, because `fetch_listings` is plural while `highlight_listing` is singular. All three use lowercase words joined by an underscore. The same listing describes StubHub as a way to explore live events directly from Claude.